**Before I refactor my agent: how do I tell which tool calls I'm allowed to answer now and finish later?**

The Claude API calls these async calls: your application replies at once with a `tool_result` marked `"status": "running"` and delivers the outcome in a later message. With a model that supports async tools, start with two checks on the tool behind the call. First, it has to be a custom tool. Second, the request has to define it. A call whose tool is no longer defined in the request can't be async.

So keep the tool's definition in every later request of the conversation, even after the call has ended, or the request returns a 400 error. Two exceptions remain for custom tools: calls that Claude's code made, and calls whose result has `tool_reference` blocks.